**Troubleshooting: output spend rose after changing Claude models**

*Symptom.* A Claude API workload that used to run without thinking was moved to a different Claude model, and it now bills more output tokens for the same requests.

*Likely cause.* Thinking is the reasoning a model produces before its visible answer. On some Claude models it is always on, and a workload that previously ran without it can bill more output tokens after moving to such a model. Check whether the new model is one of them.

*Fix that may return an error.* Disabling thinking, or giving it a budget, is not accepted everywhere. Some current Claude models answer a disabled or budgeted `thinking` configuration with a 400 error, so look up the target model's supported settings before proposing that change.

*Fix that does not work.* Lowering `max_tokens` will not make the model reason more briefly. The value is invisible to the model, so a response that reaches it is simply cut off mid-thought with `stop_reason: "max_tokens"`. If such responses start to appear, record them as failed attempts and do not resend them with the same cap.

*Fix that does apply.* Adjust the effort parameter, `output_config.effort`. Effort is what shortens reasoning, and where thinking is always on it is the main control over what thinking costs. Because lower effort exchanges capability for cost, compare levels on your evaluation, one change at a time, using only the levels the model accepts with the `thinking` setting your code sends.